Two separate views of the same retained response by an Anthropic reviewer produce two entries in the customer's Compliance API Activity Feed, because each human view of covered content is recorded. This holds on Claude Platform once Access Transparency is enabled for the organization. A pass through Anthropic's automated safety systems, which involves no interactive human access, adds no such entry. The activity type to look for in the feed is `anthropic_access`.